A business owner should be able to ignore a scheduled CRM sweep for a week and find that nothing irreversible has happened. To make that possible, deleting anything, sending a follow-up, creating a deal, closing a deal or marking it lost, and changing a deal stage (which drives forecasts the owner reports to others) are only proposed and held for the owner. These limits govern standing mode in the crm-autopilot skill of Anthropic's small-business plugin.